The Claude Enterprise end-user rollout kit, published on Claude Academy, supplies admins with material for telling employees about unified Claude (chat and Cowork combined into one experience) and for rolling it out in stages. An admin copies whichever piece is needed, fills in the bracketed blanks, and sends it under their own name. The kit does not apply to organizations that use zero data retention for Claude Code, the HIPAA-ready configuration, or customer-managed encryption keys, because unified Claude isn't yet available to them.